**Migration note: moving Spend Limits API scripts from cURL to an SDK or the `ant` CLI**

Our Claude Enterprise admin scripts call the spend limits resource of the Spend Limits API with hand-written cURL commands. They use all four of its endpoints to read members' effective limits and period-to-date spend and to set or clear per-user overrides:

- `GET /v1/organizations/spend_limits/effective`
- `GET /v1/organizations/spend_limits/{spend_limit_id}`
- `POST /v1/organizations/spend_limits`
- `DELETE /v1/organizations/spend_limits/{spend_limit_id}`

These are half of the API's eight endpoints. The other four belong to a second resource, spend limit increase requests.

**Where the endpoints live.** Each team should look under the beta namespace for its language.

| Client | Namespace |
| --- | --- |
| Python | `client.beta.organization.spend_limits` |
| TypeScript | `client.beta.organization.spendLimits` |
| C#, Go | `client.Beta.Organization.SpendLimits` |
| Java | `client.beta().organization().spendLimits()` |
| PHP | `$client->beta->organization->spendLimits` |
| Rust | `client.beta().organization().spend_limits()` |
| `ant` CLI | `ant beta:organization:spend-limits` |

**What to remove.** Each cURL command sets `x-api-key` to the Enterprise Admin API key and also sets `anthropic-version`. The second header needs no equivalent after the move, because the SDK and the CLI both send it automatically.

**What to reread.** The SDK and the CLI request further pages on their own while the caller goes through a list. The `limit` parameter therefore controls how many rows arrive per page and does not cap the total. A loop over a list created with `limit=20` in Python keeps going past the twentieth member until all results are consumed. Any script that wants only the first few rows has to stop iterating by itself.